Verification, parallel work and modular permissioning are three jobs that Anthropic says one agent-design component handles well. Anthropic's own multi-agent research system relies on it, as do many other agents the company builds on Claude Platform. The component is the subagent: a separate agent, given its own instructions, tools and context window, that a coordinator directs. Anthropic's article "Building agents: When to fold subagents into your main agent loop" calls it a core part of agent design.